Some transactions in the Claude Cookbook's MongoDB Atlas fraud-review agent, which runs on Claude Managed Agents, are to be rejected with no precedent search and no fraud-ring check. This applies when the AP2 Checkout and Payment Mandate JWTs fail validation in any of three ways, reported as `valid=false`, `constraints_satisfied=false` or `double_spend_detected=true`. The system prompt then calls for `record_decision` with `decision="reject"` at once, and the later steps for that transaction are skipped. The prompt labels this rule the hard gate, and the tool that supplies those three values is `verify_mandates`.